**Q: I've tried several Claude Agent SDK features one at a time. What does the folder layout look like when memory, commands, subagents and hooks all live in one project?**

The Claude Cookbook's chief of staff agent, a Python example published September 12, 2025, keeps everything in one project directory, `chief_of_staff_agent`:

- `CLAUDE.md` provides memory, with context such as budgets, runway and revenue.
- `.claude/output-styles` defines output styles.
- `.claude/commands` holds custom slash commands such as `/budget-impact`.
- `.claude/agents` holds subagents such as financial-analyst.
- `.claude/hooks` contains hook scripts, and `.claude/settings.local.json` configures when they trigger.

The agent also uses the Bash tool to run scripts such as `hiring_impact.py`, which determines the impact of hiring new engineers. Its examples set `cwd="chief_of_staff_agent"`, and the hook and subagent examples pass `setting_sources=["project", "local"]` so that the local hook configuration loads.